**How to extract deal facts with the deal-screening skill**

Step 1 of the `deal-screening` skill, found in the private-equity plugin of Anthropic's anthropics/financial-services repository, turns a CIM (confidential information memorandum), a teaser or a plain description into a list of facts. The skill directs Claude to work through nine items.

1. Record the company's name, location and sector/subsector.
2. Describe what the business does in 1-2 sentences.
3. Pull the financials: revenue, EBITDA (earnings before interest, taxes, depreciation and amortization), margins and growth rate.
4. Label the deal type as platform, add-on, recap, minority or carve-out.
5. Note the asking price or valuation, meaning the multiple and, if it is stated, the enterprise value.
6. Capture the seller's motivation, that is, why the company is being sold now.
7. Establish whether management is rolling or exiting.
8. Identify key customers and the concentration risk they represent.
9. List the key risks, meaning the obvious red flags.

Two of the skill's notes govern how problems found along the way are reported. The first reads, "Be direct about red flags. Don't bury concerns". The second covers weak numbers: when the financials seem inconsistent or incomplete, Claude is told to flag that explicitly. A teaser that gives revenue but omits EBITDA, for example, would call for a plain statement that the financials are incomplete.